`cost_type` and `token_type` are extra splits available on `/v1/organizations/analytics/cost` in Claude Platform's Usage and Cost Analytics API (beta). They don't use up any of the five `group_by[]` dimensions that a request may name. Any dimension left ungrouped appears as `null` in the rows. The `description` grouping of the legacy cost report has no place on this endpoint. Filters carry no such difference between endpoints: each one works on both `/usage` and `/cost`.

```
GET /v1/organizations/analytics/cost?starting_at=...&group_by[]=model&group_by[]=api_key_id
```